A new logistics coordinator has Slack access but has never connected a Claude account. He messages Claude privately about a shipment report and gets an answer, which surprises the Owner of the company's Claude organization.

This is expected behavior in Claude Tag, Claude working in Slack on Team and Enterprise plans. Someone who hasn't connected a Claude account can send Claude Tag a one-to-one direct message (DM) for a limited time, and the organization pays for it. Slack guests are excluded from this.

With no personal account to run on, the DM runs as Claude Tag itself. It has no personal connectors. It gets the access bundles (sets of connections, repositories, domains, plugins and instructions) that a channel the coordinator created in that workspace would get. An Owner who wants every interaction in channels can turn off `Allow direct messages`.